The maker of a sales-call summarizer wants customers to cover the tool's Claude usage from their own accounts. One prospect's finance lead asks two questions first: does our company qualify, and can we limit or stop the charges?

Linked billing answers both. This Claude Platform feature, in beta since November 17, 2026 with the `user-profiles-billing-2026-10-01` beta header, lets customers pay for the Claude usage in a developer's app through their own Claude organization.

Eligibility depends on how the customer pays. Linked billing works for customers whose organization pays Anthropic directly for API usage, so the developer should confirm that with the prospect first.

The controls sit with the customer in the Claude Console. There the customer can set a spend cap for the summarizer app, or unlink the app from their organization.